**Removing an RBAC Group from a Claude Enterprise tenant**

While a directory is connected, the Claude Platform Organization API cannot delete an RBAC Group that an identity provider provisioned, meaning a group with source type `"scim"`. That limit matters to anyone removing groups of users from a Claude Enterprise tenant by API. The deletion request itself is `DELETE /v1/organizations/rbac_groups/{rbac_group_id}`, with the group's ID in the path, and the operation is named Delete RBAC Group.